**Dynamic workflows in Claude Code**

Dynamic workflows were introduced in Claude Code 2.1.154 on May 28, 2026, as a way to take on larger, more complex tasks. The user asked Claude to create a workflow, and Claude then orchestrated the work across tens to hundreds of agents running in the background. The `/workflows` command displayed the runs:

```text
/workflows
```